Claude Sonnet 5.5 and Claude Haiku 5.5 are named on every platform's list for classifier refusals in the Messages API, the responses that result when a safety check declines a request. Claude Sonnet 5.6 has one exception: Amazon Bedrock does not list it. The exception does not extend to Amazon Bedrock (bedrock-runtime), a separate platform that includes Claude Sonnet 5.6 along with Claude Sonnet 5.5 and Claude Haiku 5.5.